Six GitHub repositories were supposed to become available to Claude for a laundry delivery app's engineering channels. The request returned `503`, and the developer is about to tell the team that none of them went through.

That may be wrong. In the Claude Tag API (beta, for Claude Enterprise organizations only), a `503` on a Claude Tag Bundle's repositories means that GitHub failed or refused Claude's requests, or that Anthropic couldn't complete a check. The API might have stored part or all of the change, and the response doesn't say which.

The order of steps is therefore:

1. Read the Bundle's repository list again to see what was stored.
2. If the change is still needed, retry with exponential backoff.
3. Cap the number of retries, because some causes last.

Many other requests can simply be resent unchanged after a `503`, but repository requests are an exception.